**After the trial batch, how does tabular-review handle the rest of the documents, and what's stored in each cell?**

Once the sample run is done and the schema is confirmed, the `tabular-review` skill in the `corporate-legal` plugin (Anthropic's `anthropics/claude-for-legal` repository) fans out: it uses one sub-agent per document, and the sub-agents work in parallel. Every cell in the resulting table holds four things, namely a value, a state, a verbatim quote and a location. When no positive answer can be given, the state is one of `not_present`, `unclear` or `needs_review` rather than a blank. After the fan-out, a normalization pass goes over the results and flags outliers and inconsistencies.